Amara, a site reliability engineer, wants a quick terminal check on the bucket her company connected for Claude inference data. She has an API key and the bucket's ID, and would rather not write a program for one lookup.

A single curl call to the Claude API's beta Get External Storage endpoint is enough. An External Storage is a bucket in the organization's own cloud account. She sets `EXTERNAL_STORAGE_ID` to its ID, which starts with `estrg_`, sets `ANTHROPIC_API_KEY`, and runs:

```bash
curl https://api.anthropic.com/v1/organizations/external_storage/$EXTERNAL_STORAGE_ID \
    -H 'anthropic-version: 2026-10-21' \
    -H 'anthropic-beta: efs-2026-10-01' \
    -H "Authorization: Bearer $ANTHROPIC_API_KEY"
```

The key travels as a bearer token in the `Authorization` header. A 200 response contains the `BetaExternalStorage` object. This form targets `api.anthropic.com`; Claude Platform on AWS uses a different host and AWS SigV4 signing.